**How do I get a fixed "send this to Legal" line on every NDA triage from the commercial-legal plugin?**

Configure `closing_action`. The nda-review skill in Anthropic's claude-for-legal repository tells Claude to read `closing_action` under `## NDA triage preferences` in `~/.claude/plugins/config/claude-for-legal/commercial-legal/CLAUDE.md`. If it is configured, Claude is to append the text verbatim at the end of every output. One of the skill's example configurations is:

```
closing_action: "Forward this output and the NDA to your contracts
manager."
```

When `closing_action` is not configured, the skill supplies a default line for Claude to append: "Route final NDA through your standard approval process."